Notes and reminders account for six tools in one Claude marketplace plugin. Creation is covered by `create_note` and `create_reminder`, while the `get_` side consists of `get_reminders`, `get_notes`, `get_notes_for_entity` and `get_entities_attached_to_note`. The plugin is Affinity, whose listing says users can prep for meetings using their actual notes and interaction history.